`computer_toolset_20260801` is the toolset through which Claude Mythos 5.2 supports computer use. It replaces the earlier `computer_20251124` tool type: with `claude-mythos-5-2`, a `tools` entry of that earlier type gets a 400 error on every platform other than Amazon Bedrock. Declaring the toolset is only part of the change, because the agent loop also has to be updated to work with it. On Amazon Bedrock, the earlier tool still works.